A startup offers a tool that turns a short brief into either a pitch deck or a landing page. Reviewing a week of output, the founder sees a family resemblance: pale cream pages, serif headlines with a word in italics, and rust-colored buttons. Nothing in the prompt asked for any of it.

What she sees is the default house style of Claude Opus 4.8, which has strong design instincts and applies this look consistently in both slide decks and web UIs. Its backgrounds are warm cream or off-white, at about `#F4F1EA`. Display type is serif, such as Georgia, Fraunces or Playfair, with italic word-accents, and the accent color is terracotta or amber. To get another look from Claude Opus 4.8, she can reliably either specify a concrete alternative design or have the model propose options before it builds.